The Flipsnack connector for Claude can list and search the flipbook collections in a user's account on Flipsnack, a platform for digital flipbooks such as catalogs and brochures. Listing and searching work by status, by folder or by keyword. The connector can also open the full details of any collection, and those details include the collection's direct link.